**My role is called `report-builder`. What goes in `match`?**

*Beginner here. Account 123456789012, one IAM role, STS tokens. How do I tell the Claude federation rule to accept it?*

Give `match` two fields. `subject_prefix` is compared with the token's `sub` claim, which holds the calling role's ARN in the form `arn:aws:iam::<account>:role/<role-name>`. `audience` is the audience your code passes to AWS STS `GetWebIdentityToken`, which for the Claude API is `https://api.anthropic.com`. With your role:

```json
"match": {
  "subject_prefix": "arn:aws:iam::123456789012:role/report-builder",
  "audience": "https://api.anthropic.com"
}
```

This object sits inside the Workload Identity Federation rule, next to fields such as `issuer_id` and `target`. Using the exact role ARN, as here, is the advised practice: be as specific as the workload allows.